# Decision guide: is an `:admin` scope listed for this Zoom account endpoint?

The partner-built Zoom plugin in Anthropic's knowledge-work-plugins repository has an oauth skill whose reference, granular-scopes.md, lists the granular OAuth scopes for each Zoom API endpoint. For account endpoints, those scopes end in `:master` or `:admin`. The questions below show which ending the reference offers for a given task.

**Does the app manage sub accounts?** If it only gets sub account details, either `account:read:sub_account:master` or `account:read:sub_account:admin` is listed. If it lists, creates or disassociates sub accounts, only `:master` scopes appear: `account:read:list_sub_accounts:master`, `account:write:sub_account:master` and `account:delete:sub_account:master` respectively.

**Does it change who owns the account?** Both endings are available. Updating the account owner uses `account:update:owner:master` or `account:update:owner:admin`.

**Does it touch locked settings?** The answer depends on the direction. To update them, the reference shows `account:update:lock_settings:master` and `account:update:lock_settings:admin`. To get them, it shows only `account:read:lock_settings:master`.

**Does it look up domains?** No `:admin` form is given. Managed domains are read with `account:read:managed_domains:master` and trusted domains with `account:read:trusted_domains:master`.

**Does it handle webinar registration settings?** Again the reference has `:master` only, with `account:read:registration_settings:master` for getting them and `account:update:registration_settings:master` for updating them.

**Does it call the "Update options" endpoint?** The single listed scope is `account:update:options:master`.